**Acting on each model request from a Claude Code mod**

One prompt can produce many model requests, because a turn with tool calls has several. A Claude Code mod can step in just before each is sent, whether to measure its tokens, reroute it with `next({ ...e, model })`, or reply without involving the model. Requests from subagents arrive at the same hook and carry `e.agentId`. The event is `turn.step`, and this JavaScript generator hook logs only for the main conversation.

```javascript
on('turn.step', async function* ($, e, next) {
  if (!e.agentId) $.ui.log('main conversation request')
  return yield* next(e)
})
```